**curl one-liner to invite someone to my org through the Claude API?**

This command calls Create Invite, the Claude API endpoint that invites a person to your organization by email:

```bash
curl https://api.anthropic.com/v1/organizations/invites \
    -H 'Content-Type: application/json' \
    -H 'anthropic-version: 2026-10-21' \
    -H "Authorization: Bearer $ANTHROPIC_API_KEY" \
    -d '{
          "email": "user@example.com",
          "role": "user"
        }'
```

Replace `user@example.com` with the invitee's address and set the `ANTHROPIC_API_KEY` environment variable to your key. The `user` role is accepted by Console and API organizations and by Claude Enterprise organizations. If the address already belongs to a user in the organization, the call returns HTTP 400 with the error code `already_member`. If a pending invite already exists for it, the code is `invite_already_exists`.